Halfway through a database migration, Tomás needed his screen for something else. Claude Code had built a task list for the job, and on an earlier occasion that list had vanished when he sent the conversation off to run unattended, so he had taken to copying the remaining steps into a notes file first.

Pressing `←` in Claude Code backgrounds the session: it becomes a background session, which keeps running without a terminal attached, and agent view opens to list such sessions as rows. In v2.1.210, backgrounding with `←` began carrying Claude's task list over to the background session instead of dropping it. The same version helped him spot his conversation among the others, because the row he pressed `←` from kept a bold, undimmed name after the selection moved elsewhere. Agent view is in research preview, so its interface and keyboard shortcuts may change.